**`ref/prompt` and `ref/resource` in MCP completion**

`ref/prompt` and `ref/resource` are the two reference types allowed in the `ref` field of a Model Context Protocol (MCP) `completion/complete` request, which asks a server for argument suggestions. A `ref/prompt` reference, the `PromptReference` type, points to a prompt by name:

```json
{"type": "ref/prompt", "name": "code_review"}
```

A `ref/resource` reference, the `ResourceTemplateReference` type, points to a resource through a `uri` field that holds a URI or a URI template:

```json
{"type": "ref/resource", "uri": "file:///{path}"}
```